Amara has just been put in charge of promotion for a regional music festival. She needs an overall approach for paid ads on Instagram, Facebook and TikTok, and her questions cross boundaries: what past results show, what the ads should look like, and where the budget should go.

The `adspirer-paid-social` skill, one of six skills in Adspirer's Adspirer Social Ads plugin for Claude, fits this kind of broad request. It plans and coordinates Meta and TikTok advertising through Adspirer. It is meant for paid-social strategy, for campaign planning, or for tasks that span reporting, creative and optimization.

Because Amara's request touches all three of those areas at once, this coordinating skill is the match. Any new campaign the plugin builds for her is created paused, and every spend change needs her approval.